**Worked example: logging a phone call in a law school clinic**

Suppose a clinic student has just taken a ten-minute call from a client, who said they need to respond to something by Friday. The student opens /client-comms-log, a skill in the legal-clinic plugin of Anthropic's anthropics/claude-for-legal repository. The skill is designed to be light: the student's job is a two-sentence entry after every contact, and the skill formats and appends it.

The default `--add` mode collects the case ID and then the facts of the contact. Date and time default to now. Direction is `in`, which means client to clinic (`out` is clinic to client). The medium is `call`, chosen from `call | email | text | letter | in-person | video | voicemail-left | voicemail-received`. The student's name and the client's name are recorded, and the duration is "10 min call". Had a family member or opposing counsel phoned, the client-side field would read "third-party: [description]".

Next comes the content. The logged summary covers in 2-4 sentences what happened and what was substantive. Action items run both ways: the student's obligations to the client carry a deadline, and the client's obligations to the student carry expected timing. A follow-up due date is entered if one applies. Observations such as language used, emotional tone or family dynamic go in the notes.

The entry is prepended to the case's file, so the newest contact comes first:

```
~/.claude/plugins/config/claude-for-legal/legal-clinic/client-comms/[case-id]/log.md
```

A missing file is created with a header giving case name, case ID, client, opened date and the note "Append-only. Most recent at top." Because the skill is case-scoped, it does not heavily read the plugin's CLAUDE.md configuration file.

Since this call established a deadline, the skill tells Claude to offer `/legal-clinic:deadlines --add`. It likewise routes to `/legal-clinic:semester-handoff` via `--summary` when relevant.